For some slices of an eval, the part of a Claude-powered app being edited each round may not be what limits the score, and a change of target is then worth proposing. The clue appears while sorting leftover failures in a stalled hill-climb: a transcript shows no missing fact, grading dispute, infrastructure error, organization problem or run-to-run flip. A failure outside all five root-cause buckets is read as that signal and left uncategorized.